Every excerpt that a subtitle-editing app hands back to Claude starts one line late. The developer passed the two numbers in Claude's request straight into a Python slice, which counts from zero.

Those numbers are the optional `view_range` parameter of the `view` command in the Claude API's text editor tool (`str_replace_based_edit_tool`). It is an array of two integers, the start line and the end line, and line numbers are 1-indexed: line 1 is the first line of the file. An end value of -1 means reading to the end of the file.

```json
{"command": "view", "path": "episode4.srt", "view_range": [40, -1]}
```

The app's Python handler converts the range before slicing:

```python
start, end = tool_input["view_range"]
excerpt = lines[start - 1:] if end == -1 else lines[start - 1:end]
```

The parameter applies only to files. It does not apply when `path` points to a directory.